How does a Deno script make its Claude API requests go through a proxy? The address is nested as `proxy: { url: ... }` in the options of a Deno HTTP client, and the Anthropic TypeScript SDK is then told to use that client:

```typescript
import Anthropic from "npm:@anthropic-ai/sdk";

const httpClient = Deno.createHttpClient({
  proxy: { url: "http://localhost:8888" }
});
const client = new Anthropic({ fetchOptions: { client: httpClient } });
```

Note the `npm:` prefix on the import. The two names that do the proxying are `Deno.createHttpClient` and the `client` key of `fetchOptions`.